**Keeping the real avatar in a UGC image edit**

For a UGC (user-generated content style) ad, the goal is to modify the avatar's actual photo rather than receive a freshly generated, AI-looking picture. The QuickDesign skill reports that the opening verb decides which one nano-banana-2 delivers, and extra reference images don't change that. A prompt beginning "Compose a vertical 9:16 frame..." leads to regeneration. The skill's recommended opening names the avatar reference and uses an edit-style verb, as in `Edit @Image1: add ...`.